**Q: Amber badge on a TRES gap row. Meaning?**

It marks a row with pending transactions. In the reconciliation dashboard generated by the `tres-recon-gaps` skill, from the TRES Finance plugin for Claude Code, any gap row where `pendingTransactionsCount > 0` gets an amber warning badge. The skill's reason for the warning is that those pending transactions may reduce the gap once they are confirmed. The gap here is the difference between the ledger's calculated balance and the on-chain balance, and `pendingTransactionsCount` is one of the fields the skill requests from the TRES Finance `reconciliation` query.